# Troubleshooting: Claude answered two messages in one response

**Applies to:** Claude Agent SDK sessions using streaming input (sending several messages to a session that stays open), in TypeScript or Python.

**Symptom.** Your application sent two messages and expected two answers, but one response covered both.

**Cause.** The second message went out while Claude was making tool calls for the first. A message sent during tool calls reaches Claude once those calls finish, and Claude then answers it together with the earlier message in a single response. Timing changes the outcome: if the turn ends first, Claude starts a new turn for the message.

**Fix.** Hold each message until the previous response's result message, which marks the end of that response, has arrived.

In TypeScript, make the prompt generator await a promise before its next `yield`, and resolve the promise from the `for await` loop over `query()`. Here `first` and `second` are the `SDKUserMessage` objects you want to send:

```typescript
let done!: () => void;
const finished = new Promise<void>((resolve) => {
  done = resolve;
});

async function* messages(): AsyncGenerator<SDKUserMessage> {
  yield first;
  await finished;
  yield second;
}

for await (const message of query({ prompt: messages() })) {
  if (message.type === "result") {
    done();
  }
}
```

In Python, let the `receive_response()` loop for one message run to its end before the next `client.query()` call:

```python
async with ClaudeSDKClient() as client:
    await client.query("Summarize the build errors.")
    async for message in client.receive_response():
        print(message)

    await client.query("Which one should I fix first?")
    async for message in client.receive_response():
        print(message)
```

**Check.** Count the result messages. With the wait in place, each message you send is answered in its own response.